One tempting shortcut is off limits. When sandbox code holds a key from another Claude organization, don't substitute an access token or API key from the session's own organization. Locate the affected Claude API calls and move them outside the sandbox. For a call that has to stay where it is, see whether trusting the organization that owns the credential is possible. That is how to respond to the Claude API restrictions on `limited` networking sandboxes in Claude Managed Agents (beta).